# Investment Thesis and Risk Assessment Compared

In the report that Task 5 of the initiating-coverage skill assembles (equity-research plugin, Anthropic's anthropics/financial-services repository), pages 2-5 pair the argument for a view on the stock with the things that could go wrong. This block follows the page 1 Investment Summary and precedes the "Company 101" background on pages 6-17 and the Financial Analysis on pages 18-30.

| | Investment Thesis | Risk Assessment |
|---|---|---|
| Length | 800-1,200 words | 600-900 words |
| Building block | Thesis pillar | Identified risk |
| Number of blocks | 3-5 | 8-12 |
| Words per block | 200-300 | 50-100 |

The thesis uses a few long units. Every pillar opens with a key statistic, puts a number on the financial impact and includes a timeline.

The risk discussion uses many short units sorted into four categories. Company-specific risks number 4-6, industry or market risks 3-4, financial risks 2-3 and macroeconomic risks 2-3.

Each length range corresponds to a minimum and a target in the skill's word-count table: 800 and 1,200 for Investment Thesis, 600 and 900 for Risk Factors. Neither is flagged as critical there. The other unflagged entries, given as minimum/target, are Investment Summary 500/700, Company Description 800/1,200, Management Bios 1,000/1,400, Products & Services 700/1,000, Financial Analysis 1,200/1,800 and Valuation Methodology 800/1,200.